**New here: I keep seeing both "compaction on demand" and "compaction at a token threshold." With async tools, does it matter which I pick?**

It matters. In the Claude Messages API, compaction at a token threshold is a `context_management` edit, and it works with async tools. Compaction on demand uses the `compaction` parameter. If `messages` contain a running result (`status: "running"`) or a late result (a follow-up result for the same call), that parameter returns this 400 error:

```text
`compaction` cannot be used with a running or late `tool_result`
```

The rejection persists even after every call has ended. The threshold method has one exception: the API rejects it too if `messages` already contain a `compaction` block that compaction on demand returned.